Finding out why Anthropic denied a workload's federated token means looking beyond the API response. In Workload Identity Federation, a rejected exchange can come back as status `401` with error type `authentication_error` and the generic text `Authentication failed`. The deny reason is recorded in the Claude Console, reachable through `platform.claude.com/keys/workload-identity?tab=history`, on the page called authentication history.